On Claude Opus 4.8, the effort parameter sets the balance between intelligence and token spend: capability is traded away for faster speed and lower cost. The suggested procedure has three parts. Begin with `xhigh` for coding and agentic use cases. Keep to `high` or above for most use cases that are sensitive to intelligence. Then try the remaining levels, `max`, `medium` and `low`, to tune token usage and intelligence further.